**PHP + Claude on Bedrock, no AWS access keys, just a token. What's the constructor?**

Use `Bedrock\Client::withApiKey()` from the Anthropic PHP SDK. Its first argument is your Bedrock bearer token, and its second is the AWS region. A bearer token takes the place of AWS credentials, so you don't pass an access key ID or secret key.

```php
<?php

use Anthropic\Bedrock;

$client = Bedrock\Client::withApiKey('your-bearer-token', 'us-west-2');

$message = $client->messages->create(
    maxTokens: 1024,
    messages: [
        ['role' => 'user', 'content' => 'Hello!']
    ],
    model: 'us.anthropic.claude-opus-4-6-v1',
);
echo $message->content[0]->text;
```

That request goes to Claude Opus 4.6 on Amazon Bedrock's `bedrock-runtime` endpoint. For AWS keys, the counterpart is `Bedrock\Client::withCredentials()`.